A marketing lead needs seats for three new hires on her agency's Claude Team plan. She has been messaging colleagues one by one, asking who set up the account two years ago, and nobody remembers. The answer is available inside Claude. Anyone unsure who the Primary Owner of their Claude Team or Enterprise organization is can check by going to Settings > Account. The Primary Owner is the right contact for her request, because that role alone can provision new seats; Owners, Admins and Users cannot. Each organization has only one Primary Owner, so there is a single account to find. It may turn out to be a service account that isn't tied to an individual user, since Team and Enterprise plans permit that arrangement.